Version 3 of a seating-chart helper works well for a wedding-planning app, and a colleague is about to experiment with its prompt. The developer wants the lead agent to keep using the tested version in the meantime.

Claude Managed Agents (beta) handles this with an agent reference in the coordinator's roster, the list of agents it may delegate to. The shape is `{type: "agent", id, version?}`, placed in `subagents.predefined_agents` of the `multiagent_20261001` block. Giving `version` pins that version. In Python:

```python
predefined_agents = [
    {"type": "agent", "id": seating.id, "version": 3},
    {"type": "agent", "id": caterer_finder.id},
]
```

The second entry omits `version`, which is still a pin: it fixes on whichever version is the latest when the coordinator is saved. For the seating helper, the explicit `"version": 3` avoids depending on what happened to be newest at save time.